Empty workspaces vanish without trouble in a wedding-planning agency's end-of-season sweep, but busy ones stay put. All are classic projects in Claude Enterprise, the kind that bundles chats (`is_coordinated` is `false`).

The Compliance API won't delete a classic project while any chat is attached. It returns 409 with this body:

```json
{
  "error": {
    "type": "invalid_request_error",
    "message": "The \"claude_proj_01KGp4eZNug9ri4kE35RSppq\" project cannot be deleted as it has chats attached to it. Delete or detach all chats, and try deleting the project again."
  }
}
```

Every attached chat needs one of two treatments first. Chats nobody wants are deleted with `DELETE /v1/compliance/apps/chats/{claude_chat_id}`, which permanently removes the chat, its messages, and attached files, and requires the `delete:compliance_user_data` scope. Chats the planners want to reuse are moved out of the project from claude.ai. Once no chats remain attached, retry Delete project.